**We have a Claude Console org. I'd like to use the Spend Limits API and manage groups. Possible?**

Neither is open to a Console organization, because both are reserved for Claude Enterprise (claude.ai) organizations. The Enterprise-only list in Anthropic's Admin API family has two parts.

The first part is groups, custom-role reads, Claude Academy enrollments, the Spend Limits API and the Plugins API. The second part is likewise Enterprise-only and additionally in beta: the Claude Tag API, the project tag endpoints and the Claude Code Managed Settings API.

An Enterprise organization calls the Admin API with an Enterprise Admin API key that is created in claude.ai.